**Having a cURL example but needing the Ruby call**

A working cURL request for Claude Managed Agents does not reveal how the Ruby version is spelled, and neither does code from another language's SDK. Translating by analogy can produce classes, methods, namespaces or fields that the Ruby SDK does not have. The dependable move is to check the Ruby SDK repository or the relevant docs page. The library being checked is the `anthropic` gem, installed with `gem install anthropic` and loaded with `require "anthropic"`.